**Decision Guide: Does This Code Go in the Final List?**

The procedure-coding skill in Anthropic's anthropics/healthcare repository has Claude assign CPT and HCPCS Level II procedure codes from an encounter's clinical documentation. These questions reflect its rules for what reaches the final output.

**Is the code of the form J#### or Q####?** Leave it out. The skill tells Claude not to output codes made of J or Q followed by four digits.

**Is it a CPT Category II tracking code (four digits plus F, written ####F)?** Ask whether the encounter belongs to a quality-reporting workflow. Category II codes follow the same rule as quality-reporting G-codes, so a value that happens to be recorded in routine vitals or history does not count. Include the code only if the note shows deliberate capture for reporting, through a structured screening result, measure-specific attestation language, or a quality-measure or health-maintenance section.

**Did the lookup results contain no match for the service?** Consider whether a code can be proposed with confidence. If the results hold no matching code and Claude cannot confidently propose one, the service is dropped. Guessing is ruled out.

**Is the code already listed?** Do not repeat it, since each code appears once.

**Does it belong on the claim?** If so, write it on its own line. Step 3 of the skill states the format: "After tool calls, output only the codes that belong on the claim, one per line, no other text."